A family-run dry cleaner has moved two streets over, extended its evening opening and started offering alterations. Its Google listing still shows the old shopfront photo, and two reviews are waiting for an answer.

Windsor.ai for Social Media, a connector in the Claude marketplace, can bring a Google Business Profile up to date. It updates details, categories, services, service areas, attributes, address, hours and open status. It adds or removes photos, replies to reviews, and publishes, edits or deletes posts. For this shop, that means a new address, new hours, alterations added to the services, the old photo removed and a current one added, replies to both reviews, and a post announcing the move. The owner connects the profile and asks Claude for the changes; the connector's listing says Claude requests confirmation of each change before it runs.